Reviewing the feature eligibility table, and the list of what isn't covered, comes before the decision, because the decision can't be reversed by an administrator. That is how HIPAA readiness works on Claude Platform on AWS: after it's enabled, the configuration stays in place for good and applies across the entire organization. A company that enabled it earlier on a different Anthropic organization doesn't have it here, since it doesn't carry over between organizations.